**Academy enrollments in the Anthropic Java SDK**

Academy enrollments became supported in the Anthropic Java SDK (anthropic-sdk-java) with version 3.26.0, released on 2026-12-21. The support was added as an API feature of that release. A Java project on version 3.25.0 or an earlier version predates it and has to upgrade to work with Academy enrollments.